**Q: I'm on version 0.2.0 of Anthropic's TypeScript Foundry SDK and can't find any middleware option on the client. Am I missing something, or does it not exist?**

Your version is too old. Middleware support was added to the client of the Anthropic Foundry SDK for TypeScript (the `packages/foundry-sdk` package in `anthropics/anthropic-sdk-typescript`) in version 0.3.0, released on 2026-06-05. Version 0.2.0, from 2025-11-18, was the release that introduced the Foundry SDK, and it predates that feature. Upgrade to 0.3.0 or a later version to get client middleware. If you jump as far as 1.0.0 (2026-10-21) or beyond, be aware that 1.0.0 carried a breaking change for API version `2026-10-21`.